**I've run GTM for years and want Claude to go through my existing tags and then help set up new tracking. Which part of Markifact's plugin handles that kind of hands-on job?**

Use the `google-tag-manager` skill. It is one of two skills in Google Tag Manager by Markifact, a plugin for Claude, and it works with Google Tag Manager (GTM) through Markifact. Its description in the claude.com marketplace names tasks that include container audits, reviewing tags, triggers and variables, building tracking changes in a workspace, and previewing. Going through your existing tags falls under the audit and review tasks, while setting up new tracking matches building changes in a workspace, which you can then preview. The plugin's other skill, `getting-started`, is meant for onboarding and workflow guidance.